Mei, a hobbyist who streams a weekly board-game night, has an SDL2 window open and a texture ready. What she still needs is the handful of lines that push each new camera picture onto the screen.

The SDL2 example in the Zoom plugin's Video SDK Linux guide (Anthropic's knowledge-work-plugins repository) does the upload with `SDL_UpdateYUVTexture`. Zoom's raw video is YUV420, with a full-resolution Y plane and smaller U and V planes, so the call passes the Y buffer with `width` and the U and V buffers with `width / 2`. No RGB conversion is needed. Three calls then draw the frame, in order: `SDL_RenderClear`, `SDL_RenderCopy` and `SDL_RenderPresent`. All of this runs inside `onRawDataFrameReceived`, where `data` is the frame.

```cpp
SDL_UpdateYUVTexture(texture_, nullptr,
                    (Uint8*)data->GetYBuffer(), width,
                    (Uint8*)data->GetUBuffer(), width / 2,
                    (Uint8*)data->GetVBuffer(), width / 2);

SDL_RenderClear(renderer_);
SDL_RenderCopy(renderer_, texture_, nullptr, nullptr);
SDL_RenderPresent(renderer_);
```